Added seats on a Claude Team plan count toward the pooled Claude API credit starting with the next billing month's credit, not the current one. Each Standard seat contributes $20 USD and each Premium seat $100 USD, and the pool stays capped at $500 USD. A team with four Premium seats ($400 USD) that adds two more mid-month sees no change that month, then receives $500 USD rather than $600 USD.